The missing register in the customer-inquiry-intake skill of Anthropic's Claude for Manufacturing plugin lists fields that nobody stated. Each entry records four things: the line, the field, why it matters and where it should have come from. According to the skill's registers reference, the last two are what make an entry actionable. A bare "Packaging not stated" is a complaint, while the same entry with a reason and an expected origin becomes a question that, in the reference's words, "answers itself half the time."